The founder of a secondhand furniture marketplace finds a tutorial about reviewing ads automatically. She wonders whether it applies to seller listings, and whether she can save time by copying its sample rules into her own site.

The tutorial is the Claude Cookbook guide "Content policy enforcement with Claude". Its worked example is ad-creative clearance for Northwind, a fictional media network, and two more domains, marketplace listings and community content, reuse every line of the Python code. Each domain has its own schemas, policy documents and labeled samples under `data/<domain>/`, so the pattern fits her case.

She should not copy the rules. All data in the notebook is synthetic, including the companies, brands, policies and creative images. The rules illustrate the pattern, don't represent real advertising or moderation requirements, and must not be used as compliance guidance.